The lead developer of a warehouse slotting planner wants one baseline permission rule for the agent's toolset, stated in a single place and easy to spot in review. She has been hunting through the per-tool settings for it.

Claude Managed Agents, a beta feature of the Anthropic Java SDK, keeps that baseline on the agent toolset, `BetaManagedAgentsAgentToolset20260401Params`. Its builder has a `.defaultConfig(...)` method that takes a `BetaManagedAgentsAgentToolsetDefaultConfigParams`, the toolset's default settings. Calling `.permissionPolicy(BetaManagedAgentsAutoPolicy.builder().build())` on that object makes the auto policy the toolset's default permission policy.

```java
var toolset = BetaManagedAgentsAgentToolset20260401Params.builder()
    .defaultConfig(BetaManagedAgentsAgentToolsetDefaultConfigParams.builder()
        .permissionPolicy(BetaManagedAgentsAutoPolicy.builder().build())
        .build())
    .addConfig(BetaManagedAgentsWebFetchToolConfigParams.builder().enabled(false).build())
    .addConfig(BetaManagedAgentsWebSearchToolConfigParams.builder().enabled(false).build())
    .build();
```

The finished toolset goes to `.addTool(toolset)` on `AgentCreateParams.builder()`. The two `addConfig` lines are a separate matter: they configure single tools, here turning off web fetch and web search, which slotting work does not need.